**The `oidc` provider of a federated actor**

`oidc` is one of the four `provider` types that a `federated_actor` can have in activity records from the Claude Compliance API endpoint `GET /v1/compliance/activities`. A federated actor is an external identity acting without an Anthropic-provisioned account or service account, and the `oidc` type says that a customer-registered OIDC federation issuer asserted it. The provider object has an optional `issuer` field containing that federation issuer's URL. When the credential presented by the caller failed verification, `issuer` is null.